**`aggregate-result.json` and `--json` output**

`aggregate-result.json` is the JSON result of a `claude plugin eval` run, and the `--json` option emits the same document, to stdout or to a path ending in `.json`. The document has `schemaVersion: 1`. A CI script checking a Claude Code plugin's results can parse either one.

```bash
claude plugin eval . --json results.json
```

Later Claude Code versions can add fields, so write the script to ignore any field it doesn't recognize.